**Claude returned three tool calls in one response, the second blew up, and the third never ran. What did I structure wrong?**

Most likely your `try` surrounds the whole `for` loop. In a manual Python loop on the Claude API, wrap each `tool_use` block's execution separately, so that every call gets a result even when one fails. Successes and errors go into the same `tool_results` list. Append `response.content` as the assistant turn first, then send the list as one user message. Below, `run_tool` is your own dispatcher function.

```python
tool_results = []
for block in response.content:
    if block.type == "tool_use":
        try:
            result = run_tool(block.name, block.input)
            tool_results.append({"type": "tool_result", "tool_use_id": block.id,
                                 "content": json.dumps(result)})
        except Exception as exc:
            tool_results.append({"type": "tool_result", "tool_use_id": block.id,
                                 "content": str(exc), "is_error": True})

messages.append({"role": "assistant", "content": response.content})
messages.append({"role": "user", "content": tool_results})
```